A live pair-programming editor pays a premium for speed on Claude Opus 5.5 through the Claude API. Its developer wants to know whether that option survives a move to Claude Fable 5.2, and at what price.

The option is fast mode, turned on with `speed: "fast"`. Claude Fable 5.2 supports it in Messages API requests on the Claude API, just as Claude Opus 5.5 does, so the setting stays in the request.

The rates change. In fast mode, Claude Fable 5.2 costs $16 USD per million input tokens and $80 USD per million output tokens, while Claude Opus 5.5 costs $8 USD and $40 USD.

Claude Mythos 5.2, available only to verified organizations, supports fast mode in Messages API requests as well. On the Claude API its fast mode price equals that of Claude Fable 5.2.